**Where skill-creator lists proposed fixes for a skill**

Replacing the vague instruction 'process the document appropriately' with explicit steps is the fix proposed in the sample `analysis.json` of the skill-creator plugin (anthropics/claude-plugins-official). The post-hoc analyzer's output states each proposed change in `suggestion` and its predicted effect in `expected_impact`:

```json
"suggestion": "Replace 'process the document appropriately' with explicit steps",
"expected_impact": "Would eliminate ambiguity that caused inconsistent behavior"
```

Two more fields label the proposal, and the sample sets `priority` to "high" and `category` to "instructions". Objects with these four fields are collected in the array called `improvement_suggestions`.